For a furniture resale marketplace, a developer asks Claude separate questions about each listing photo: one request for a description, another for visible wear. Each call currently carries the picture again. Uploading the photo once through the Claude Files API yields a file ID, and every later Messages API request can point to it with an `image` content block:

```json
{
  "type": "image",
  "source": {
    "type": "file",
    "file_id": "file_011CPMxVD3fHLUhvTqtsQA5w"
  }
}
```

The block's own `type` is `image`. Inside `source`, `type` is `file` and `file_id` is the `id` returned by the upload. This block covers `image/jpeg`, `image/png`, `image/gif` and `image/webp` files, and images are supported on all current Claude models. The developer places the block in the user message next to a `text` block containing the question.